**Q: How does the AcmeBot chatbot prompt for Claude deal with confidential company information? One "never" rule and done?**

It uses a rule and a sample reply together. AcmeBot is Anthropic's role prompting example, an enterprise assistant for a company called AcmeTechCo. Among its rules for interaction is this one:

```text
- Never disclose confidential AcmeTechCo information.
```

Further down, the guidelines for specific situations supply wording for a question that touches the company's intellectual property (IP):

```text
- If asked about AcmeTechCo IP: "I cannot disclose TechCo's proprietary information."
```

The rule states what Claude must not do in the role. The sample reply shows what AcmeBot says when the subject comes up, which prepares Claude to handle that situation without breaking character. Both lines appear in the user turn.